**Removing and restoring content in Zoom: mail threads compared with cloud recordings**

Zoom Mail and Zoom Cloud Recording name their removal and restoration permissions differently. The comparison below follows the granular scopes reference in the partner-built Zoom plugin of Anthropic's knowledge-work-plugins repository, which maps Zoom API endpoints to OAuth scopes. Suffixes such as `:admin` mark variants of a base scope.

| Operation | Base scope | Variants listed |
|---|---|---|
| Move a thread to TRASH | `email:write:trash_thread` | `:admin` |
| Move a thread out of TRASH | `email:write:untrash_thread` | `:admin` |
| Delete a thread | `email:delete:thread` | `:admin` |
| Delete one recording file | `cloud_recording:delete:recording_file` | `:admin`, `:master` |
| Delete a meeting's or webinar's recordings | `cloud_recording:delete:meeting_recording` | `:admin`, `:master` |
| Recover a single recording | `cloud_recording:update:recover_single_recording` | `:admin`, `:master` |
| Recover a meeting's recordings | `cloud_recording:update:recover_meeting_recordings` | `:admin`, `:master` |
| Delete a meeting or webinar transcript | `cloud_recording:delete:meeting_transcript` | `:admin` |

The action words differ between the products. Zoom Mail files both TRASH moves under `write`, the same action as its thread update scope, `email:write:thread`. Cloud Recording files both recovery operations under `update`.

Granularity differs too. Recording deletion and recording recovery each have one scope for a single item and another for a meeting's recordings as a whole.

Transcripts resemble mail threads in their variants. Neither the delete scope above nor `cloud_recording:read:meeting_transcript`, which gets a meeting transcript, is listed with `:master`. The thread reading scopes, `email:read:thread` and `email:read:list_threads`, likewise come in base and `:admin` forms.